**Q: I assumed prompt caching was the last word for long chats on the Claude API. We cache, yet we still upload the whole growing conversation each turn. Is there anything else?**

Yes: message threads. They target exactly that wait, a long and growing conversation uploaded again on every call. You use them on top of prompt caching, so keep the caching you have.

Three kinds of workload are a poor fit. One-call tasks are the first. The second is code that rewrites conversation history, so check whether your app alters earlier turns. The third is any workload that needs context editing or compaction. If your chat app falls outside all three, message threads are worth timing against your current setup.